A small travel agency wants an agent that checks hotel availability on websites with no programmatic interface, plus a second agent that works an old desktop booking program. The developer has started writing browser automation from scratch.

The browser and computer toolsets in the Anthropic Python and TypeScript SDKs (both in beta) need a driver, the code that operates the browser or desktop. Four partners publish their own:

| Partner | Toolset covered |
| --- | --- |
| Browser Use | Browser |
| Browserbase (Stagehand driver) | Browser |
| Daytona | Computer |
| E2B | Browser and computer |

For the hotel sites, Browser Use, Browserbase, or E2B fits. For the desktop program, the choices are Daytona or E2B, and E2B alone covers both jobs. Set the driver up as the provider's docs describe, then pass the driver instance itself as the `tools` entry of the tool runner.